# What the Zoom Video SDK UI Toolkit Provides

The Zoom Video SDK UI Toolkit is a set of ready-made interface components for adding video conferencing to a web application. The pre-built video UI guide in the Zoom plugin, found in the partner-built folder of Anthropic's knowledge-work-plugins repository, groups its built-in features into eight areas.

Four areas concern media. The video grid offers gallery and speaker views and switches between them automatically. Audio controls cover mute and unmute, device selection and background noise suppression. Video controls cover turning the camera on and off, device selection and virtual backgrounds. Screen share lets a user present a screen or window, with annotation support.

The other four concern people and preferences. Chat carries in-session messages with emoji support. The participants list gives hosts controls such as mute and remove. Settings holds device management, quality statistics and theme selection. Reactions include emoji reactions and a raised hand.

An application can display these pieces in two ways. Composite Mode, which the guide calls the easiest, renders the full interface with a single call:

```javascript
uitoolkit.joinSession(container, config);
```

Component Mode, meant for custom layouts, makes the same call and then places individual pieces in containers the developer chooses:

```javascript
uitoolkit.joinSession(container, config);
uitoolkit.showControlsComponent(controlsContainer);
uitoolkit.showChatComponent(chatContainer);
uitoolkit.showUsersComponent(usersContainer);
```

The toolkit is distributed on npm under the name `@zoom/videosdk-zoom-ui-toolkit`. A live demo runs at sdk.zoom.com/videosdk-uitoolkit, the official documentation is at developers.zoom.us/docs/video-sdk/web/ui-toolkit/, and Zoom keeps sample apps on GitHub for React, Vue.js, Angular and plain JavaScript.